Counting a member's roles gives different results by organization type. A person who can use two workspaces in a Claude Console organization has a role in each of the two, plus a single role across the organization such as developer or admin. A person in a Claude Enterprise organization has one role there, such as user, organization owner, or primary owner. That organization-wide assignment is the organization role.